**Q: This is driving me a bit nuts. Claude Code's auto mode blocks the same internal domain over and over, and I keep approving it by hand. Is there a lasting fix?**

Repeated denials for one destination usually mean the auto mode classifier is missing context. Out of the box it trusts only your working directory and the current repo's configured remotes. You have two ways to fill the gap: add the domain to `autoMode.environment` yourself, or run `/auto-mode-setup` and have Claude Code draft the entries.

Afterward, run `claude auto-mode config` to confirm the change took effect. If you've been approving from the **Recently blocked** tab in `/permissions`, note that this adds no permission rule, and a retried action goes through the check again, so it can be blocked again.